**Q: My Claude Code link to the Timebase Historian stopped working. Is the plugin's connect skill only for first-time setup?**

No, it covers repairs as well. The connect skill in the Timebase Historian plugin has two jobs: connecting Claude Code to a Timebase Historian MCP server, and fixing a connection that is not working. Its description in the Claude marketplace says to use it when a user wants to add, set up or sign in to the Historian from Claude Code. A broken link to Timebase Historian, the time series historian that the plugin works with, therefore falls within what connect is meant to handle.